A Claude pilot staffed entirely by fans of AI produces false positives, so admins should deliberately bring sceptics in alongside enthusiasts. They should also balance technical and non-technical people from several departments, aiming for one such person for every 25–50 users. Names can come from function leads, who are asked to nominate, and from usage analytics: Anthropic's per-user activity data reveals power users early. Those selected this way become the rollout's champions, who drive peer adoption of Claude on their teams.